**Skipping the file copy because cleanup is disabled**

*We turned off idle cleanup before restoring our self-hosted Claude Managed Agents database, as required. My colleague says that makes copying `/workspace` files unnecessary. Right?*

Your colleague is mistaken. Starting the sandboxes near the end of the restore permanently deletes the `/workspace` files of all sessions created since the backup, and it does so even with idle cleanup off.

Before you reach that step, save the files you want to a `.tar` file for each such session and confirm with `tar -tf` that the expected files are listed. An agent wrote them, so treat them as untrusted: unpack them in an empty directory and don't run `git` there.